Two colleagues at a property firm have both finished learning the basics of Claude Cowork and want Claude nearer to where they spend the day. Hana lives in her browser, while Felix does almost everything in M365. They ask each other what to install first.

Claude in Chrome and Claude in M365 are additional surfaces, meaning places where a person can work with Claude, and a user installs them. The Claude Academy course "Introduction to Claude Cowork" advises picking the surface that aligns with where most of your real work happens, installing it, and using it on one task. By that rule, Hana installs Claude in Chrome and Felix installs Claude in M365. Each then chooses a single task from their own work and tries the new surface on it.